`stop_reason: "pause_turn"` on a Claude Messages API response that uses the web search tool means the API paused a long-running search turn before it finished. To let the turn carry on, make a new request that includes the paused assistant message exactly as it was returned. A request that enables Resumable Messages, a beta feature, continues with its resumption token.

```json
"stop_reason": "pause_turn"
```